When `AnthropicAWS()` is constructed in Python with no arguments, its region and workspace come from the environment: Claude Platform on AWS clients (in beta) look at `AWS_REGION` and `ANTHROPIC_AWS_WORKSPACE_ID`. To set either in code, pass it at creation:

```python
from anthropic import AnthropicAWS

client = AnthropicAWS(aws_region="us-west-2")
```

The workspace counterpart is `workspace_id` (Go `WorkspaceID`, TypeScript and PHP `workspaceId`, Java `.workspaceId()`, C# `AwsClientOptions.WorkspaceId`, Rust `.workspace_id()`). Expect an error if the client finds no workspace ID, or requires a region and finds none.